A cloud administrator has set up Claude Code for her team on Amazon Bedrock. One developer reports that automatic approvals never go through. Waiting and retrying brings the same message each time, saying a model is `temporarily unavailable`.

That message comes from Claude Code's auto mode when the model it uses to classify actions is unavailable. For a transient failure, a retry after a few seconds is the fix. On Amazon Bedrock, a message that returns on every retry calls for a different check: whether the account can invoke the model the message names.

She reads the model name at the start of the message and then takes one of two routes. For standard Amazon Bedrock models, she confirms that the IAM policy allows invoking that model. For Mantle model IDs, she contacts her AWS account team.